**Repointing workers from Anthropic's hosted Managed Agents service to our self-hosted server is only a URL change, isn't it?**

The same workers can serve your server, but there are three steps:

1. Give the process that polls for work the three `export` values printed by the admin CLI, `cma-server-admin`: `ANTHROPIC_BASE_URL`, `ANTHROPIC_ENVIRONMENT_ID`, and `ANTHROPIC_ENVIRONMENT_KEY`.
2. Start that process with `histchars`, `HISTFILE`, and `INPUTRC` set.
3. Apply the production changes and check each session's image for the required packages, shell settings, and archive scripts.

The environment key goes to the polling process and stays out of session containers. Each container gets the work item's secret through `ANTHROPIC_WORK_SECRET_FILE` and a server address that it can reach. Webhook-triggered workers are the exception, because a self-hosted server sends no webhooks.